**Final Checklist of the Deck Check Report**

The Final Checklist is the last section of the Deck Check Report template, which the ib-check-deck skill defines in the Pitch Agent plugin of Anthropic's anthropics/financial-services repository. It consists of five Markdown checkboxes, all unchecked in the template. IB in the third item stands for investment banking.

```markdown
## Final Checklist
- [ ] Numbers reconciled
- [ ] Narrative matches data
- [ ] Language meets IB standards
- [ ] Charts sourced
- [ ] Formatting consistent
```